**What `interleaved-thinking-2025-05-14` adds**

Sent with an extended thinking request (fixed budget via `budget_tokens`) on the Claude API, this beta lets Claude think after tool results. Leave it out and Claude thinks a single time per turn, at the beginning. The beta helps only on models where interleaving works. Claude Opus 4.6 is not one of them: it ignores the beta, and adaptive thinking is the choice there.

```text
interleaved-thinking-2025-05-14
```